The SDK client for Claude Managed Agents on Amazon Bedrock (beta) is included in the same packages that serve Claude in Amazon Bedrock. Install the latest SDK version with that product's install commands, or upgrade through your package manager if the SDK is already present. A REST API is the alternative, and AWS's guide to Claude Managed Agents links to its reference.